To help Claude see how one document relates to another, store the two together. Product specs, a competitive analysis and messaging notes for the same launch are an example of files that belong with each other. In the Claude apps, the place to group them is a single project, a workspace whose knowledge base every chat inside it can access, and placing related files there helps Claude connect them.